**What x-ray reads are said to achieve**

X-ray reads, in the code-modernization plugin for Claude Code, attach earlier analysis to Claude's reads of legacy files. The README for the plugin's live pane claims two effects: the model stops re-deriving what three stages already worked out, and it stops calling code dead when the map knows that code is reached. The feature also handles a path mistake. When a read misses because a cited path was taken from the workspace root, it is told where the file is under the legacy root. The pane lists each such read with a short note.